The ic-memo skill in anthropics/financial-services, Anthropic's GitHub repository for financial-services workflows, says that the financial tables in an investment committee memo "should tie". It gives Claude three checks to carry out: that EBITDA bridges, that sources & uses (abbreviated S&U) balances, and that the returns math is consistent.